The `/ip-legal:takedown` skill, in the ip-legal plugin of Anthropic's claude-for-legal repository, has a pre-delivery gate, a loud warning step that runs before any final output is written. The skill lists bypassing this gate among the things it does not do. It states that the gate runs every time in `--send` mode, which drafts a §512(c)(3) DMCA takedown notice, and every time in `--counter` mode, which drafts a §512(g)(3) counter-notice.